To view or update the catalyst calendar, the anthropics/financial-services repository on GitHub offers a dedicated slash command. Anthropic bundles it in the equity-research vertical plugin, one of the repository's plugins that group skills, slash commands and data connectors by financial-services vertical. The command is named `catalysts`, and the Markdown file that defines it is `plugins/vertical-plugins/equity-research/commands/catalysts.md`.